**An older wording of the settings mismatch error**

Viktor staffs an internal help desk. A ticket arrives from an engineer who can't register an add-on catalog in Claude Code, and the pasted message matches nothing in his notes:

```text
Cannot add marketplace "<name>": its network source differs from the one declared for it in settings (kind, target, or a fetch-shaping field such as headers / ref / path / sparsePaths)
```

Claude Code used this wording before v2.1.287. From that version on, the same error reads `Cannot add marketplace "<name>": its source doesn't match its extraKnownMarketplaces entry in user or managed settings`.

A marketplace is a catalog of plugins, and the error means the source the engineer gave differs from the one the `extraKnownMarketplaces` setting declares for that name. Viktor suggests running `/plugin marketplace list` in a session to see whether it's already registered.